**My system prompt tells Claude Opus 5.6 to skip articles and drop grammar to save tokens. It was written for an older model, and now the output is hard to read. Should I add more style rules to fix it?**

Take rules out before you put any in. When Claude Opus 5.6 writes in a way that's hard to follow, look through your system prompt for outdated style rules and delete them. An instruction to drop grammar for brevity, like yours, is exactly the kind to remove. In Anthropic's testing, Claude Opus 5.6 wrote more naturally once such rules were gone, and the text was easier to read as a result. Make the edit in new conversations only, because changing a system prompt mid-conversation can return a 400 error.